**Credentials for Messages API requests that use an MCP tunnel**

A Messages API request using an MCP tunnel on Claude Platform (research preview, for reaching private Model Context Protocol servers) must be made in the workspace where the tunnel was created. Any of these credentials works:

- a CLI sign-in token for that workspace
- a Workload Identity Federation token for that workspace with the `workspace:inference` or `workspace:developer` scope
- a Developer API key scoped to that workspace
- a Developer API key scoped to the organization, with the `anthropic-workspace-id` header set to that workspace